**When Claude asks before acting in a 3B tenant**

Changing or deleting data in a 3B tenant is flagged, and the flag is there so that Claude checks with the user before it goes ahead. Tools that only read are the other case: they can run without a confirmation on each call. This split between read-only tools and data-changing actions is stated in the Claude marketplace listing for the Tines 3B connector.